Connecting, training and retaining the people who represent a brand every day is the purpose that one company in the Claude marketplace states for its product. The company calls that product a modern Employee Experience platform, and its name is Oneteam. This characterization is the company's own wording, taken from the listing where users can add Oneteam's connector to Claude.